The `anthropic_workspace` resource places its workspace in the region given by `aws_region` when the Anthropic Terraform provider runs on Claude Platform on AWS. Using the new workspace takes a second configuration. Apply the resource first, then set the resulting workspace ID as `workspace_id` in the provider block of that second configuration. The first configuration below creates a workspace named `research` in `us-west-2`.

```hcl
provider "anthropic" {
  platform       = "aws"
  aws_region     = "us-west-2"
  aws_account_id = "123456789012"
  workspace_id   = "wrkspc_01AbCdEf23GhIj"
}

resource "anthropic_workspace" "research" {
  name = "research"
}
```